**Q: A coworker warned me that my saved Claude Console bookmarks died when the site moved. Do I need to redo them all?**

Your coworker has it wrong. On January 12, 2026, the Claude Console moved to `platform.claude.com` as part of Anthropic's Claude brand consolidation, and `console.anthropic.com` began redirecting to the new address that day. Anthropic said that existing bookmarks and links would continue working through the automatic redirect, so nothing has to be redone. For any new bookmark, `platform.claude.com` is the Console's home address.